Telling Claude in a prompt to "cite your sources" leaves the references as ordinary generated text. A more dependable route exists, in which the Claude API does the parsing into defined response formats and pulls the supporting passage (`cited_text`) straight out of the supplied material. References produced this way come with a guarantee: they are valid pointers into the documents in your request. Enable the citations feature on your documents to get this behavior.